**Q: Our Claude Code telemetry dashboard is full of a plugin called "third-party" and a skill called "custom_skill". Nobody installed anything with those names. What are they?**

They're redaction placeholders. For plugins that are neither built in nor from official-tier marketplaces, Claude Code hides names in OpenTelemetry events by default, and each event does it differently:

* `plugin_loaded` sets both `plugin.name` and `marketplace.name` to the literal string `third-party`.
* `plugin_installed` omits both attributes.
* `skill_activated` omits both attributes and sets `skill.name` to `custom_skill`.

Setting `OTEL_LOG_TOOL_DETAILS=1` on the exporting machines puts real names on these three events.